The Primary Owner at a logistics firm hears that Claude suddenly opens a category of files it used to refuse. He wants to find out what changed, and he would also like a count of the files refused last month.

The firm uses sensitivity label blocking, a beta for Claude Enterprise plans that keeps content with chosen Microsoft Purview labels from Claude. The organization's audit logs help with his first question. Connecting or disconnecting a Microsoft Entra tenant, and adding or removing a label, are recorded there, so he looks for a removed label or a disconnected tenant.

The logs can't give him the count, because Claude's audit logs don't include an event for each blocked file or email. To confirm blocking after restoring a label, he waits 30 minutes and asks Claude to open a labeled test file through the Microsoft 365 connector.